# Questions and Answers: Tokens in MCP Inspector v2

**Why does a debugging tool need a token at all?**
The MCP Inspector holds real credentials and launches real processes. Its browser-based web client talks to a Node server that owns the MCP connections and will start stdio processes on request. The API token keeps that capability away from other things that can reach the port.

**Which requests must carry it?**
All requests to `/api/*`. The token is per-launch and travels in the header `x-mcp-remote-auth: Bearer <token>`. Nothing else is gated: the page, its static assets and the probe endpoint `GET /healthz`, whose whole reply is `{"status":"ok"}`, are served without it.

**Is the web backend the only token-guarded component?**
No. The mcpdo daemon, a long-lived Inspector process that keeps live connections open, is protected by a token together with same-user file permissions.

**Would a long custom token make the web backend safe to expose?**
It would not. `GET /` returns HTML with the token injected, so that a bookmark or reload still works, and anyone able to load that page can read it. A value pinned through `MCP_INSPECTOR_API_TOKEN` is disclosed exactly as a generated one is. The address that the backend binds matters more than what the token says.

**Where do the OAuth tokens acquired by the Inspector go?**
They are stored as secrets, subject to `MCP_INSPECTOR_PERSIST_TOKENS`. Secrets go to the OS keychain when one is available. Otherwise the Inspector moves to a file on its own, and the file stays plaintext unless you provide a key.

**Do these answers cover Inspector 1.x?**
They describe v2. The 1.x line is limited to security fixes until January 1, 2027, its end-of-life date.